**Is a short description enough for a support ticket about thinking?**

*I was going to write "getting a 400 about thinking blocks on the Claude API, please help" and leave it there. My lead says that's too thin. What's missing?*

Two items are missing. Include the `request-id` header of the response that failed, and paste the whole error message rather than a paraphrase. Many thinking errors are 400 `invalid_request_error` responses, and the text is what tells them apart. A missing signature and an invalid one, for example, read differently:

```text
messages.{i}.content.{j}.thinking.signature: Field required
messages.{i}.content.{j}: Invalid `signature` in `thinking` block
```

Your draft would fit either of those, so copy the message in full and put the `request-id` value beside it.